Marta administers Claude for a design agency and keeps a list of everything her team has chosen to install. Her usage report shows `anthropic-skills`, which is not on her list, and she wonders who added it.

Most likely no one did. In results from the Claude API's Get Plugin Usage endpoint, `GET /v1/organizations/analytics/plugins` (beta organization analytics), the `plugin_name` value `anthropic-skills` is usually not a plugin that members installed. The row collects use of skills that the Claude desktop app adds to some of the Cowork and Claude Code sessions it runs. Examples include Anthropic's built-in skills and skills that are enabled on a member's account. Marta can read that row as skill activity in those desktop app sessions and keep it apart from her list of installed plugins.